**My whole setup lives in Notion pages and databases. With Notion leaning into Claude agents, should I expect those to be replaced by something new?**

Not according to Notion product manager Eric Liu. When Anthropic asked him how Notion would change over the next six months, in a Q&A about its work with Claude Managed Agents, he said Notion would keep the same primitives, meaning its basic building blocks, around the page and the database. The additions he described were elsewhere: Notion was going to build a lot more around version control and humans in the loop. He tied this to an interface that is increasingly about people reviewing the work of agents.